In the back office of a dental-supply wholesaler, one laptop is never allowed to sleep. It runs a loop that waits 24 hours and then starts an agent to review overdue orders, and whenever someone closes the lid, that day's review is skipped.

Claude Managed Agents replaces the loop with a scheduled deployment, a beta feature. A scheduled deployment lets an agent start its own sessions on a recurring cron schedule, so the work happens on a predictable cadence with nobody triggering it. The developer creates and manages the deployment through the Deployments API, which is part of the Claude API. She passes the session configuration together with a `schedule` that holds a cron `expression` and a `timezone`; in the Python SDK the call is `client.beta.deployments.create`. The same API lets her inspect the deployment's run history.